**After converting MCP tools with Anthropic's client-side helpers, do I have to write the execution code myself?**

No. Model Context Protocol (MCP) tools converted by the Anthropic SDK's client-side helpers, such as Python's `async_mcp_tool`, are made for the SDK's tool runner, which handles tool execution automatically. It sits under the SDK's beta messages namespace, and its name varies by language:

| Language | Tool runner |
| --- | --- |
| Python | `client.beta.messages.tool_runner()` |
| TypeScript | `client.beta.messages.toolRunner()` |
| Java | `client.beta().messages().toolRunner()` |
| PHP | `$client->beta->messages->toolRunner()` |
| C# | `client.Beta.Messages.ToolRunner()` |
| Go | `client.Beta.Messages.NewToolRunner()` |

With Python's `AsyncAnthropic` client, pass the converted tools as `tools` and get the final message with `await runner.until_done()`, where `runner` is the object that `tool_runner()` returns.